A company that wants Anthropic to bill it for the Claude usage inside the Mintlify documentation platform can arrange this by linking its Claude Platform organization in Mintlify. The option is open if that organization is billed directly by Anthropic. Mintlify's Claude Marketplace listing calls the arrangement linked billing and marks it as being in beta.